**`Box` with `flexDirection: 'column'` in a Claude Code mod**

`Box` is the element that arranges other elements in a Claude Code mod's interface. The nested elements go in its `children` array, and `flexDirection: 'column'` stacks them one per line. This JavaScript example draws `Plain text` on the first line and the word `bold`, in bold, on the second:

```javascript
Box({
  flexDirection: 'column',
  children: [
    Text({ children: ['Plain text'] }),
    Text({ bold: true, children: ['bold'] }),
  ],
})
```